**I assumed the big MCP clients had always asked for refresh tokens with `offline_access`. Wasn't this a solved problem before anyone wrote guidance on it?**

It wasn't. When Model Context Protocol proposal SEP-2207 was created on 2026-02-04, it reported that major MCP clients, Cursor, Claude and VS Code among them, were not explicitly requesting refresh tokens through the `offline_access` scope, the OpenID Connect convention for making that request. The reason was uncertainty: a client did not know whether the Authorization Server it was talking to supported the scope, expected it, or required it. That gap was one of the motivations for the proposal. The observation describes those clients at the time the proposal was written and may not match their behavior today.